"We're already approved, so can we switch it on for customers today?" The founder of a construction-estimating tool asks this in a standup. The tool calls Claude through Claude Platform on AWS, and the founder is talking about Anthropic's safeguards program.

Approval removes one step only. On Claude Platform on AWS and Claude Models on Google Cloud (Anthropic managed), an approved company doesn't have to request access to Enterprise Frontier Safeguards (EFS). Two things still stand before the rest of setup. First, an admin accepts the terms by going to the Claude Console's Grants or Programs page, clicking **Open Verification Portal**, and following the instructions for the platform. Second, the company asks its Anthropic account team for the remaining setup steps and waits. Work on those steps starts only after the team confirms that the organization can offer EFS to its customers.